**Do the name and description variables for pinned models work through an LLM gateway, or only on cloud providers?**

*We route Claude Code through a gateway using `ANTHROPIC_BASE_URL`.*

The name and description variables work in both setups. Claude Code has three companion suffixes for a pinned model's variable: `_NAME` for the display name in the `/model` picker, `_DESCRIPTION` for the text describing it, and `_SUPPORTED_CAPABILITIES` for the features the model supports.

All three take effect on third-party providers such as Amazon Bedrock, Google Cloud's Agent Platform, and Microsoft Foundry. The `_NAME` and `_DESCRIPTION` variables also take effect when `ANTHROPIC_BASE_URL` points to an LLM gateway. In your setup, `ANTHROPIC_DEFAULT_OPUS_MODEL_NAME` and `ANTHROPIC_DEFAULT_OPUS_MODEL_DESCRIPTION` label the pinned Opus row.